A user writes, "Help me respond to this customer service ticket." Claude first requests `view` of `/memories`, and the application replies with a listing that includes `customer_service_guidelines.xml` and `refund_policies.xml`. Next Claude views the guidelines file, receives its contents from the application, and bases its help on those guidelines. This sequence of request, listing, file read, and answer is the typical flow of the Claude API's memory tool on Claude 4 and later models.